Async tools in the Claude Messages API affect how `stop_reason: "end_turn"` should be read. Claude can end its turn while a tool call that the application answered with `status: "running"` hasn't finished. The application sends that call's result once it's ready. If the response is empty and an async call is still running, don't send a continuation prompt, meaning a new user message such as "Please continue".